"Specific beats generic" is the reasoning behind replacing a broad question about a proof's correctness with a search for particular numbered errors. A verifier asks whether the proof commits, for example, the #4 mistake or the #40 mistake, and it has a checklist in the form of a refutation taxonomy with 7 categories. In math-olympiad, the competition math skill in Anthropic's claude-plugins-official repository, these targeted checks go by the name pattern-specific attacks.